**Q: When did Claude first get the ability to look things up on the internet?**

Anthropic announced web search for Claude on March 20, 2025, in a post titled "Claude can now search the web." The feature let Claude search the internet so that its responses would be more up-to-date and relevant. On that date it was a feature preview for paid Claude users in the United States, used in conversations with Claude 3.7 Sonnet after the user turned it on in profile settings. A later update, dated May 27, 2025, said web search had become available globally on all Claude plans.